**I archived a Claude API environment last month and tried to tidy up its name today. The call came back 400 with `environment_archived`. I thought archiving just hid it from view?**

Archiving also blocks edits. An archived environment cannot be updated, and the Claude API's beta Update Environment method (`POST /v1/environments/{environment_id}`) answers such a request with HTTP status 400 and the error code `environment_archived`. You'll find that code in the response body as the value of `error.details.error_code`. The cause is the environment's archived state, so changing the contents of your request body won't get around it, and a rename is refused like any other update.